**`client.beta.sessions.create` for a multiagent session**

In the Python SDK, `client.beta.sessions.create` starts a Claude Managed Agents (beta) session. For multiagent orchestration, it references the lead agent, meaning the agent created with a `multiagent` block:

```python
session = client.beta.sessions.create(
    agent=lead_agent.id,
    environment_id=environment.id,
)
```

The lead delegates as needed to the agents in `subagents.predefined_agents`. Unless they are turned off, it can also delegate to inline agents, which are unsaved agents defined when work is handed out. These settings belong to the `multiagent_20261001` type, which Amazon Bedrock doesn't offer.